**Q: What string do I pass as the model name for Sonnet 4.6? Does it change between the Claude API and the cloud platforms?**

On most platforms the model ID for Claude Sonnet 4.6 is the same:

```
claude-sonnet-4-6
```

That ID applies on the Claude API, Microsoft Foundry, Claude Platform on AWS, and Claude Models on Google Cloud, in both the Google managed and Anthropic managed offerings. The version is written with a hyphen, `4-6`, and not with a dot. One platform differs: Amazon Bedrock's `bedrock-runtime` endpoint uses the Bedrock-style ID `global.anthropic.claude-sonnet-4-6`. Claude Platform on AWS is separate from Amazon Bedrock and takes the plain `claude-sonnet-4-6`.